**Code for the CRDT pattern**

The CRDT (conflict-free) pattern in the Zoom plugin's Collaborative Apps guide, in Anthropic's knowledge-work-plugins repository, starts by importing `yjs` and importing `WebrtcProvider` from `y-webrtc`. The Zoom App reads the meeting UUID from `zoomSdk.getMeetingUUID()`, creates a document with `new Y.Doc()`, and passes the UUID as the room name, along with the document, to `WebrtcProvider`. Changes then sync automatically via CRDT.

```javascript
import * as Y from 'yjs';
import { WebrtcProvider } from 'y-webrtc';

const { meetingUUID } = await zoomSdk.getMeetingUUID();
const ydoc = new Y.Doc();
const provider = new WebrtcProvider(meetingUUID, ydoc);
// Changes sync automatically via CRDT
```